What surrounds a system instruction inside `messages` decides whether the Claude Messages API accepts it. On its left must be a `user` turn (a turn of `tool_result` blocks counts) or an `assistant` turn whose ending is a server tool result. On its right must be an `assistant` turn or the end of the array. It also may not split a `tool_use` block from the matching `tool_result`. Missing any one condition yields a 400 error. These constraints apply to mid-conversation system messages, available on select models, whenever they carry `text`, `tool_addition`, or `tool_removal` blocks.